Users of an app may start seeing refusals that a second Claude model answered earlier in the day, with no change to the request. A possible cause is that the second model has used up its rate limit. Under server-side fallback (beta, Claude Messages API), which retries refused requests on another model, a fallback model without room means that the refusal is what comes back. Estimating the expected volume of refusals and setting that model's limits to match prevents this.